One investigator on a planned device trial once consulted for the manufacturer, and the lead physician wonders where the protocol should explain how ties like that will be handled.

Section 10.1.12, Conflict of Interest Policy, is the place. It belongs to `FDA-Clinical-Protocol-Template.md`, the template shipped with the clinical-trial-protocol skill in Anthropic's anthropics/healthcare repository on GitHub. Its instruction reads: "This section should include a description of how the study will manage actual or perceived conflicts of interest." Both kinds count, so the physician describes the handling of real conflicts and of those that only appear to exist.

The instruction is in italics, which marks it as text to delete from the finished protocol. Below it sits bracketed example text, offered as a guide to customize, followed by an `<Insert text>` placeholder.